**Reviewing a pull request that enables Claude in a new Slack workspace**

*Question: A colleague's Terraform change sets `enabled = true` on a freshly connected workspace. The HCL looks fine to me. Anything outside the diff I should verify before approving?*

Yes: the Claude Tag spend limit. Claude Tag has no monthly limit of its own until someone saves one in claude.ai, so confirm there whether a limit exists before Claude is turned on in a newly connected Slack workspace.

The reach of the change makes this check relevant. On an `anthropic_beta_claude_tag_slack_workspace` resource, `enabled = true` turns Claude on in every channel that doesn't set its own value. Anthropic's Terraform provider makes the change through the Claude Tag API, which is in beta and available to Claude Enterprise organizations only.